**Tightening tool permissions while sessions are live**

*We have long-running sessions and want to move from `always_allow` to `always_ask`. What needs updating so that old and new sessions both follow it?*

Two things. In Claude Managed Agents (beta), permission policies live in the agent's `tools` configuration, which you set at creation and can change later by updating the agent. That update affects only sessions created afterward.

Sessions already running hold on to the toolset configuration they were created with, so they would continue to run calls without a check under `always_allow`. For each existing session that should switch to `always_ask`, where every call waits for approval, update that session's tools. Updating the agent covers future sessions, and updating each session's tools covers the current ones.